A student named Leila is writing her first Go program that calls Claude, a flashcard generator for her chemistry course. She types the repository address from memory as her import line, stopping at the repository name, and then wonders what to call the package in her code, since the path contains hyphens.

Both answers come from how the Anthropic SDK for Go, the library for reaching the Claude API from Go, is imported. The import path ends in `/v2`, and that suffix is part of the path she has to write. Inside the program, the package goes by the name `anthropic`:

```go
import (
	"github.com/anthropics/anthropic-sdk-go/v2" // imported as anthropic
)
```

With that line in place, Leila prefixes the SDK's functions and types with `anthropic.`, as in `anthropic.NewClient` and `anthropic.MessageNewParams`.